**Google Cloud credentials for hooks, MCP servers and Code tab commands**

Running the following command is one way for a person to get their own Google Cloud credentials onto a computer:

```
gcloud auth application-default login
```

Those credentials became necessary on 2026-11-10 for anything among Code tab commands, hooks and MCP servers on the computer that calls Google Cloud. The requirement came in Claude Desktop v5.1231.0 and applies to people who use Sign in with Google on Vertex AI.